**My understanding is that in the estate-and-tax-brief skill, a read where only some calls errored still comes back `OK`. Is that right, and what happens to the fields that failed?**

Yes, that's right. In this Claude for Financial Advisors skill, a read where some calls were answered and others returned an error comes back `OK`. The fields it filled go into the brief as returned and are never marked pending. A field the read marks "— not available ([system] returned an error: …)" is handled differently: the brief shows it as "— pending [system]", along with the error that came back. The skill's reasoning is that an error says nothing about what the system holds.